Rosa coordinates volunteers for a food bank. Her chat messages sometimes come out with messy formatting, and she has trouble tracking down old files and the right people to contact. She wonders whether the add-on she uses with Claude Code carries any guidance on either problem.

The Slack plugin for Claude Code, kept under `partner-built/slack` in Anthropic's knowledge-work-plugins repository, includes two skills, each a body of guidance for one kind of task. The first, slack-messaging, gives guidance for composing well-formatted Slack messages using mrkdwn syntax, which bears on Rosa's formatting trouble. The second, slack-search, gives guidance for effectively searching Slack to find messages, files, channels, and people, which matches her hunt for old files and contacts. These two skills come alongside the plugin's five slash commands, such as `/slack:draft-announcement <topic>`.